A game studio's tools programmer wants her build agent to ask a person before it uses one particular tool. She first tried passing the tool's name as a bare string in a list of rules, which does not match the type the Python Agent SDK declares.

Each rule in a `PermissionUpdate`, the SDK's object for changing permissions from code, is a `PermissionRuleValue`. This dataclass describes a rule to add, replace or remove. It has a required `tool_name` string and an optional `rule_content`, a string that defaults to `None`.

```python
rule = PermissionRuleValue(tool_name="Bash")
update = PermissionUpdate(type="addRules", rules=[rule], behavior="ask")
```

The rule object carries no verdict of its own. Whether it allows, denies or asks comes from the `behavior` field of the enclosing `PermissionUpdate`.